# What makes an offering non-promptable on Claude Platform

Companies that build on Claude Platform often pass Claude's capabilities on to their own customers, called end customers. When such a company wants to give those end customers Enterprise Frontier Safeguards (EFS), each offering first has to be classified as promptable or non-promptable.

A promptable offering lets end customers write open-ended instructions to Claude and receive open-ended output. A coding assistant is the typical case: people ask for anything and get the code that Claude writes. A non-promptable offering reliably limits the instructions, the output, or both. A meeting recap limits the instructions, a shopping assistant that returns only catalog listings limits the output, and a fraud check that shows "approved" or "declined" limits both.

The word "reliably" carries the definition. A limit counts only when the product enforces it with guardrails. Writing a system prompt that tells Claude to stay on topic does not make an offering non-promptable, because end customers who can type their own requests are still giving open-ended instructions, whatever the system prompt says. For the same reason, an assistant confined to one field, such as legal research, remains promptable if people ask in their own words and see Claude's answers as written.

The classification has practical consequences. Promptable and non-promptable offerings each have their own set of requirements under EFS, and the class determines two things: which end customers the offering can serve, and how many user profiles the company needs. End customers of a promptable offering have something close to general API access to Claude, so each one must be eligible for EFS when first served with it.